**Paragraph-length search hits, sentence-level citations**

*Vector search returns paragraphs. I want Claude to cite the exact sentence inside each one. Which document type?*

Plain text, with one document per retrieved chunk. In retrieval-augmented generation (RAG) on the Claude API, the document type decides how fine citations can be. The API splits a plain text document into sentences, so Claude can cite a specific sentence inside the paragraph you retrieved.

Custom content documents serve the opposite need. The API keeps their content blocks as supplied, so choose them when your RAG chunks should not be split any further, or when you want to customize the extra splitting yourself. The chunks can go into one custom content document or several. Either way, set `citations.enabled=true` on every document.